**Can a client fetch back a file that it uploaded?**

No. On a self-hosted Claude Managed Agents server, an uploaded file can't be downloaded by clients, though it can still be listed, inspected through its metadata, or deleted. The upload reaches the model by a different route: once a message refers to it in a `document` block or an `image` block, the server adds it to the model requests for that session. These rules belong to the Files API, which is in preview on self-hosted servers.